# Design note: a table for Claude project document events from the Compliance API

This note defines how an internal dashboard stores three activity types about documents in Claude projects. All three arrive from the Claude Compliance API endpoint `GET /v1/compliance/activities`.

| Activity type | What it records | Document ID |
|---|---|---|
| `claude_project_document_deleted` | A document was deleted from a project | Included |
| `claude_project_document_access_failed` | An attempt to access a project document failed | Optional, nullable |
| `claude_project_document_bulk_deletion_audit_truncated` | A bulk deletion request failed with more documents requested than individually recorded in the audit log | Not in the schema |

**The project column is required.** Every one of these types includes `claude_project_id`, so it serves as the grouping key.

**The document column allows null.** A deletion supplies `claude_project_document_id` for the removed document. A failed access omits that field when the request carried no well-formed document identifier, and the bulk truncation activity describes a whole request instead of one document.

**Two count columns apply to truncation rows only.** `requested_count` stores how many documents the bulk request asked to delete in total, and `audited_count` stores how many of them received an individual audit record. The dashboard shows both, because the individual records alone understate the size of such a request.

**Names do not come from `filename`.** On `claude_project_document_access_failed` that field is deprecated and no longer populated. When the activity has a `claude_project_document_id`, the dashboard obtains the name from the Compliance API project documents endpoint. On `claude_project_document_deleted`, `filename` is also deprecated and unpopulated, and the name can't be looked up once the document is deleted, so those rows display the document ID.